# Deciding what to do with each `stop_reason` in a Python MCP chatbot

Every Messages API response carries a `stop_reason`, which says why Claude stopped. The Python client in the Model Context Protocol (MCP) "Build an MCP client" tutorial uses it to decide whether to keep looping and what to store in `self.messages`, the conversation history.

Its `process_query` method adds the user's query to the history and then calls `claude-haiku-5-5` in a bounded loop, with `MAX_TOOL_TURNS = 10` and `MAX_TOKENS = 10000`:

```python
history_length = len(self.messages)
self.messages.append({"role": "user", "content": query})

for turn in range(MAX_TOOL_TURNS + 1):
    response = self.anthropic.messages.create(
        model=ANTHROPIC_MODEL,
        max_tokens=MAX_TOKENS,
        system=SYSTEM_PROMPT,
        messages=self.messages,
        tools=self.tools,
    )
```

| `stop_reason` | What the user sees | What happens to the history |
|---|---|---|
| `refusal` | "[The model declined to answer; the query is not kept in history]" | `del self.messages[history_length:]` removes the query |
| `max_tokens` | The partial text, then "[Reply cut off at the max_tokens limit]" | The truncated reply is not added |
| `tool_use`, below the limit | A line for each tool call | The assistant message and tool results are added, and the loop continues |
| `tool_use`, at the limit | "[Stopped after 10 tool-use turns]" | The loop ends |
| Anything else, usually `end_turn` | The reply | It is added only when `response.content` is non-empty |

Two rows have a specific reason behind them. A refused query is deleted because the whole history goes out with each request, and a follow-up question would otherwise resend it. The check on the last row exists because the Messages API rejects an assistant message that is empty, so an empty reply is never stored.